**400 error after changing `order_by` on the chat list**

*I switched our organization-wide Compliance API export (Claude Enterprise) from the default sort to `order_by=updated_at` and reused my stored `after_id`. Now it's a 400. Isn't the cursor just a chat ID?*

It isn't. In organization-wide List chats queries, cursors are opaque values bound to the sort key they were issued under. An `after_id` from a `created_at` walk is rejected with a 400 error under `updated_at`, and the reverse is also true. Begin a new walk under the new sort and store the cursor it returns.

Review your time filters as well, because they must match the sort key. Use `updated_at.*` bounds with `order_by=updated_at`, and `created_at.*` bounds with the default `order_by=created_at`.